**Q: My understanding is that the agent templates planned for the Claude for Healthcare repo would reuse the plugin skills, just running somewhere other than Claude Code. Have I got that right?**

Yes, that matches the stated plan. The README of the `managed-agents/` directory in Anthropic's anthropics/healthcare repository describes the intended `agent.yaml` templates as carrying "the same skills as the plugins." The difference lies in where they run: the templates are meant to be deployed behind a customer's workflow engine instead of in an interactive Claude Code session. They would target the Managed Agents API (`/v1/agents`).

The repository's plugin skills include prior-auth, fraud-detection, icd10-cm and clinical-note-extract, among others. Keep in mind that the templates are still only planned, since the directory is a placeholder whose README says "Nothing here yet."